An init failure that mentions a HashiCorp address instead of Anthropic's is a sign of a missing declaration in a multi-module project. `terraform init` falls back to `hashicorp/anthropic` and stops whenever a module uses the beta Anthropic Terraform provider without declaring where it comes from. The version constraint stays in the root, while each module that uses the provider gets its own `required_providers` entry containing `source = "anthropics/anthropic"`:

```hcl
required_providers {
  anthropic = {
    source = "anthropics/anthropic"
  }
}
```